Priya, a site reliability engineer, has fixed a small bug in the Terraform provider that her team uses to manage its Anthropic organization as code. She wants to send the fix to the project and wonders whether any paperwork comes with it.

A signed agreement is required. The GitHub repository anthropics/terraform-provider-anthropic holds a file named `CLA.md`, which contains the Individual Contributor License Agreement, version 2.2, for the Anthropic Terraform project. Anthropic, PBC owns and manages that project. The agreement states that the company must have a signed Contributor License Agreement (CLA) on file from each contributor, indicating agreement with its license terms. Its stated reason is to clarify the intellectual property license granted with contributions from any person or entity. Priya reads `CLA.md` and signs the CLA so that Anthropic has it on file.